**Permission policies for the writer agent**

`auto` and `always_ask` are the permission policies to keep on the writer's tools when a Claude Managed Agents (beta) multiagent session is divided among a lead that assigns tasks, a fetcher that reads the web, and a writer that changes files or records. The fetcher builds its results from untrusted pages, and the lead can forward that text to the writer. The fetcher also keeps two outbound paths: sites on its `web_fetch` list and queries to the search provider. This Python toolset puts the writer's `write` tool on `auto`:

```python
tools = [
    {
        "type": "agent_toolset_20260401",
        "default_config": {
            "enabled": False,
            "permission_policy": {"type": "always_ask"},
        },
        "configs": [
            {
                "name": "write",
                "enabled": True,
                "permission_policy": {"type": "auto"},
            },
        ],
    },
]
```